Sensitive values such as database credentials, TLS certificates, API keys and tokens should never be committed to git, should be rotated regularly and should have access limited with RBAC. In Kubernetes they go into Secrets, and production setups should use an external manager like Vault or AWS Secrets Manager. Feature flags, application config files and environment-specific settings are not sensitive and go into ConfigMaps. That is the guidance of Kubernetes Operations, the example skill in plugin-dev's enterprise-devops sample plugin in anthropics/claude-plugins-official.